**I'm new to running a gateway. Is there a simple way to see whether something is buffering responses before we give people Claude Desktop?**

Yes, and it takes only a terminal. Run a streaming `POST /v1/messages` request with `curl -N` against the hostname that your clients use, so that the request follows the same route as Claude Desktop on 3P (third-party) traffic.

Then watch the output. Events should print as they are generated. If they all arrive in one burst at the end, something on the route is buffering. An LLM gateway for Claude Desktop must stream responses without buffering, including the provider's SSE `ping` events, because compaction of long conversations and Auto mode verdicts are affected otherwise.